**Sampling settings, forced tools and prefills block break measurement**

A recorded request that ends in an assistant prefill, changes `temperature`, `top_p` or `top_k` from their defaults, forces `tool_choice` to `any` or `tool`, or gives `thinking.type` the value `enabled` or `disabled` may come from an older Claude model. Replayed to count prefix breaks (edits that invalidate later `thinking` blocks under preserved thinking), it can be rejected before any check happens. List these shapes and convert them ahead of measuring. The model that turns them away is Claude Fable 5.2.